A factory's maintenance-log summarizer runs on hosts managed by SPIRE, and the endpoint that publishes SPIRE's signing keys answers only on the plant's internal network. Anthropic cannot fetch keys from it, yet the developer still wants the workload's JWT-SVID (SPIRE's signed identity token) to authenticate to the Claude API.

Workload Identity Federation handles this with `inline` mode, in which the JSON Web Key Set (JWKS) is registered directly. First fetch the keys from the SPIRE OIDC Discovery Provider:

```bash
curl https://oidc-discovery.prod.example.com/keys
```

Then register the federation issuer with `"jwks": {"type": "inline", "keys": [...]}`, filling in the contents of the returned `keys` array. The `issuer_url` can remain an internal address, because in `inline` mode Anthropic only compares it against the token's `iss` claim and never attempts to reach it. Inline keys must be updated each time SPIRE rotates them.